**I thought Cowork was desktop-only. Am I stuck at my computer if I want to use it?**

Not necessarily. The Claude Desktop app is where Cowork lives, but it isn't the only place you can reach it. Remote sessions, which run on Anthropic's servers, make your Cowork sessions available on the web and on mobile too. The catch is that remote sessions depend on your plan, so check whether yours includes them before counting on opening Cowork from a browser or a phone. Without them, use Cowork in Claude Desktop.